Orion by Gravity connects a business's metrics with external data sources, according to the plugin's listing in the Claude marketplace. The listing pairs this capability with a premise about a company's own data, stating that "Your data is only telling half the story." Both the capability and the premise are claims made by the listing for this Claude plugin.